The agentpolicy account, if compromised, cannot widen a ceiling (the signed maximum access for a kind of Claude Managed Agents agent), according to the openshell-policy threat model in anthropics/claude-quickstarts: with `protect_signers` it can neither sign nor replace the signers file. It can do everything else. It holds the OpenShell gateway certificate, so it can approve any rule on any sandbox until that sandbox's next `verify-sandbox`, and it writes the ledger, the environment map and `policy.yaml`.